**Why bother splitting @Claude's read and write access into separate identity profiles?**

To limit blast radius. That is the reason given by the `config-guide` skill in Anthropic's claude-tag-troubleshoot plugin, which helps set up and debug @Claude. In the arrangement it recommends, a profile with read-only GitHub permissions is bound at org scope, while a profile with write permissions is bound only to the agent scopes (channels) where Claude should be allowed to push or merge. With write access confined that way, a misconfigured or experimental channel can't accidentally write to production repos.